**Setting up gateway tokens for Claude in Rust. Which extra crates, and can I use a default HTTP client for the token call?**

Run `cargo add anyhow oauth2`. For the HTTP client, follow the Anthropic Rust SDK (beta) gateway example and turn redirects off, so the client secret isn't sent on to another address:

```rust
use oauth2::{
    ClientId, ClientSecret, TokenUrl,
    basic::BasicClient,
    reqwest::{self, redirect},
};

let token_url = TokenUrl::new("https://auth.example.com/oauth/token".into())?;
let oauth = BasicClient::new(ClientId::new("my-client-id".into()))
    .set_client_secret(ClientSecret::new("my-client-secret".into()))
    .set_token_uri(token_url);
let http = reqwest::Client::builder()
    .redirect(redirect::Policy::none())
    .build()?;
```

The token comes from a client-credentials exchange. Inside the async function passed to the SDK's `credentials()` method, call `oauth.exchange_client_credentials()` and send the resulting request with `request.request_async(&http).await?`.